After an acquisition, an insurance-quoting company has two engineering groups. One reaches Claude through Claude Platform on AWS, the other through Claude Models on Google Cloud (Anthropic managed). A developer writing a combined spending report has drafted a ticket asking both groups for an admin key from the Claude Console.

The ticket asks for the wrong thing. On both of those cloud platforms, requests to the Usage and Cost Analytics API (in beta) use the platform's own credentials.

The credentials used elsewhere belong to other setups: Claude Console organizations send a Console Admin API key or another Admin API credential, such as an `org:admin` access token, and Claude Enterprise organizations send a key with the `read:analytics` scope. The developer rewrites the ticket so that the AWS group authenticates with Claude Platform on AWS credentials and the Google Cloud group with that platform's credentials.